**My account just switched to the version of Claude without separate Chat and Cowork options. Did I lose my old Cowork tasks and setup? I had several half finished.**

You kept them. That version is the unified Claude experience, in which chat and Cowork share one conversation. Your connectors, skills, artifacts, and files carry over, and your Cowork tasks open as they did before, so you can continue them. Look in **Recents** (claude.ai/chats), where they appear together with your chats.

Cowork's features are now available from any conversation, apart from the unified experience's limits; for instance, **Search** doesn't include older Cowork tasks. On Enterprise plans, tasks that ran on your computer open read-only if an admin turns **Cowork** off for your role or organization.